**Q: We finished setting up our customer-managed key this morning, and then I went through a batch of controls on the Security posture page and typed in answers. Those answers are under our key now, I hope?**

Possibly not. A customer-managed encryption key (CMEK) might not take effect the moment you set it up. What decides the matter is whether the key was in effect when each answer was saved.

Your typed answers are attestation comments, the written responses saved when someone attests to a security control on the Security posture page in claude.ai. With CMEK, comments are stored encrypted with your key, but one saved before the key takes effect stays under Anthropic's key.